Every Friday, Tunde wants a summary of three competitors' pricing pages. He asked Claude to draft the instructions for this recurring job, and later to revise them.

This is a Cowork scheduled task, and its instructions are called its prompt. In **Manual** mode, for a task running on his computer, Claude fetches the links in the scheduled task's own prompt without asking. His three pages will be read with no approval step.

Because Claude can write or change the prompt for him, Tunde should check the links in it each time Claude does so: after the first draft and after every revision. Those links are fetched without a question.

This holds for the latest version of Claude Desktop. Earlier versions and tasks in the cloud can differ, and organizations that deploy Claude Desktop with their own model provider use admin settings instead.